**Q: How does Claude Managed Agents on Amazon Bedrock work out which skills are in my sandbox folder, and will my client be asked to approve anything for it?**

The service builds the list of sandbox skills by running a fixed command in the session's sandbox. Your client is never asked to confirm that command, so you should not expect a confirmation request for this step. A sandbox skill here is a folder of skills for the session's sandbox, described by `BetaManagedAgentsSandboxSkillParams`. One condition does apply: the model gets the list only if the session's agent has the `bash` tool enabled, and only the `bash` settings on that agent count.